**Streaming plus automatic tool calls in Go: which constructor?**

Use `NewToolRunnerStreaming()`. The Go SDK for the Claude API includes a beta tool runner, `BetaToolRunner`, that runs the tool use loop automatically, and it comes in a streaming variant. Two names change compared with the ordinary runner. You create the streaming runner with `NewToolRunnerStreaming()` where you would otherwise call `NewToolRunner`, and you iterate over it with `AllStreaming()`, the streaming counterpart of the `All()` iterator. A Go program that wants streamed responses from Claude while tools are being called therefore doesn't have to give up the runner and write the loop by hand.